**Q: I'm attached to a background session running a self-paced `/loop`. How do I leave without killing the loop, and how do I stop it on purpose?**

On Claude Code v2.1.295 or later, press `Ctrl+C` twice at the idle prompt to leave and press `Esc` to stop. That release made `Ctrl+C` at the idle prompt of an attached background session (one whose full conversation you have opened) leave the loop's pending wakeup alone, so two presses detach and the loop keeps running. It also made `Esc` at that prompt stop the self-paced loop and show a `Pending wakeup cancelled` notice.

Be careful on older versions of agent view, which is in research preview. The first `Ctrl+C` could end a self-paced loop without saying so, and `Esc` didn't stop a loop that had moved to the background with the session.